In the "Build faster with Claude on Google Cloud" webinar series from Anthropic and Google Cloud, every session is devoted to a specific implementation topic. A session has three components. It offers live technical demonstrations, it presents implementation patterns for building production-ready Claude use cases on Google Cloud, and it gives answers to top developer questions from the community.